Claude Code can access two kinds of things that an MCP server exposes: tools and resources. Anthropic's June 18, 2025 announcement of remote MCP support explains what this access makes possible. Claude Code can pull context from a developer's third-party services, and it can also take actions within those services. Dev tools, project management systems and knowledge bases are the examples of such services that Anthropic named.